# Lab exercise: build three requests from one stored history

**Scenario.** A conversation on the Claude API is stored as an original system prompt, a tool list, and messages. One message has `role: "system"` and adds an instruction. Model P accepts such messages and has preserved thinking, meaning that its thinking blocks (resent reasoning) face a prefix check on `system`, `tools`, and earlier messages. The router sends one turn to Claude Opus 4.7 and then returns to P.

**Task.** Describe each request, then compare with the solution.

| Request | Model | System prompt and tools | Messages |
| --- | --- | --- | --- |
| 1 | P | Original | Full history |
| 2 | Claude Opus 4.7 | Original plus the moved instruction and any needed tool changes | History without `role: "system"` messages |
| 3 | P | Original | Full history, including the Opus 4.7 turn |

**Request 2.** Opus 4.7 returns a 400 error for `role: "system"` messages, so the router omits them here while storage keeps them. The edit is safe on the Claude API because Opus 4.7 lacks preserved thinking, and the check skips such models and their blocks.

**Request 3.** Carrying over the edited prompt or the shortened message list can fail the prefix check and produce a 400 error.

**Follow-up: whose reasoning is read?** Opus 4.7 belongs to the group of Claude Opus 4.8, Sonnet 5, Haiku 4.5, and earlier Opus, Sonnet, and Haiku models. Those models read only each other's blocks, so P's blocks are dropped in request 2. Every Claude model reads blocks from that group, so in request 3 P can use any thinking from Opus 4.7 along with its own.